**Glossary: Terms for Tools and Agents on Claude Platform, for Go Developers**

**Claude Managed Agents.** The default surface on Claude Platform for building an agent. It also serves as an alternative to the Messages API for a large job that is not an agent but applies the same step to many items. Three conditions come with it: it is a beta product, some platforms do not offer it, and files must be uploaded or a GitHub repository mounted.

**Dynamic workflows.** A way of running a job in Managed Agents in which many agents move through its pieces phase by phase. It suits work that fans out and work that needs a team of agents.

**Budget (Managed Agents session).** Something a session needs when it uses dynamic workflows, since tokens are consumed by every agent in the run. Its amount is given in cents.

**Tool runner (`BetaToolRunner`).** The beta component of the Anthropic Go SDK that manages the tool use conversation automatically. It is preferred to a manual loop.

**Manual loop.** A tool use loop written by the developer, used when a tool call needs a person's approval first, or for custom logging or conditional execution.

**`toolrunner` package.** The package that builds tools for the runner, at import path `github.com/anthropics/anthropic-sdk-go/v2/toolrunner`.

**`NewBetaToolFromJSONSchema`.** The `toolrunner` function that creates a tool from a name, a description and a handler function:

```go
weatherTool, err := toolrunner.NewBetaToolFromJSONSchema(
    "get_weather",
    "Get current weather for a city",
    handler,
)
```

Despite the function's name, the caller supplies no schema.

**Generated schema.** The description of a tool's input that the Go SDK produces from the struct tags on the handler's input type, for example a `GetWeatherInput` struct with a tagged `City` field.